The stop reason `model_context_window_exceeded` joined the Claude API on September 29, 2025. Anthropic introduced it so that a developer could request the maximum possible tokens without calculating input size. With this stop reason available, working out how large the input was no longer had to come before asking Claude for the most tokens possible.